**How to find the slow or wrong step in a Claude Managed Agents thread**

Use this procedure when an agent's reply was late or incorrect and the session's OpenTelemetry spans are in your observability platform. A thread is one line of conversation in a session, and multiagent orchestration can give a session several.

1. **Isolate the thread.** Filter on `gen_ai.conversation.id`, whose value is the session thread ID. Sort by start time so that the spans read as a transcript.

2. **Pick the turn.** Each agent turn is an `anthropic.session.turn` span, alongside one span for each Sessions API request. A turn started by a request hangs under that request's span. Measure the turn itself, because it can continue after the request's server span closes, and the request's duration then understates the work.

3. **Compare the turn's children.** Expect an `anthropic.model_request` span for every model request and a span for every outcome evaluation. Tools that the API runs get tool spans such as `anthropic.tool_use bash`, apart from the cases listed in the tool span reference. A nested `anthropic.session.turn` is a turn on another thread, with model requests of its own. The longest child is the first suspect for latency.

4. **Read what went in and out.** This step needs the Full content mode, since Metadata only is the default and carries no prompts or responses. On the turn span, `gen_ai.input.messages` shows your messages and tool results, `system.message` events, and messages from other threads. `gen_ai.output.messages` shows the agent's messages, tool uses, and tool results.

5. **Check the system prompt.** Go back to the thread's first turn span and read `gen_ai.system_instructions`.